**Q: I inherited a backlog of four Claude admin automation tickets: member changes, a monthly spend report, a Claude Code usage report and an activity log pull. One API or several?**

Several, because the API follows the job.

- **Member changes:** the Admin API manages the organization. It covers members, workspaces and Developer API keys in Claude Console, and members and groups in Claude Enterprise.
- **Spend report:** the Usage and Cost Analytics API reports token usage and cost for either kind of organization.
- **Claude Code report:** the Analytics APIs report either Claude Code use or how people use Claude in Claude Enterprise.
- **Activity pull:** the Compliance API reads activity records, and in Claude Enterprise also chats and files.

All four tickets start with a credential, which comes from Admin API keys and tokens.